The receptionist bot at a veterinary clinic books appointments through Claude, and its developer has built a homemade `ask_claude()` wrapper. Over a year the wrapper has gathered print statements, a retry loop and a bit of code that tags each request. New code sometimes forgets the wrapper and calls the client directly.

The Anthropic SDK has a proper place for this work: middleware, also called an interceptor. It is a hook that runs your code before the HTTP client sends a request and again after the HTTP client receives the response, and it can inspect or replace either one. Middleware is meant for cross-cutting concerns, the jobs that apply to many calls: logging, custom retries, request annotation, and sending a declined request to a fallback model. The developer registers it when creating the client. In Python that is `Anthropic(middleware=[logging_middleware])`, where `logging_middleware` is a function the developer writes.